**Surely an agent that's only listed isn't validated until it starts?**

*I added a rarely needed helper to the predefined agents that my agent lists. I figured its model only matters once it runs, but now creating sessions with async tools fails.*

Its model matters from the start. At session creation, Claude Managed Agents (beta, header `managed-agents-2026-04-01`) checks the model of each predefined agent that your agent lists, including one that the session never starts. If the helper's model lacks async tool support, you get a 400 with code `async_tools_unsupported` and a message containing `does not support async tools`. The message names the offending model, so compare it with the helper's. Either choose a supported model there or create the session without `async_tools`.